**How to run a tool yourself and add a follow-up with the C# tool runner**

The beta tool runner in the Claude C# SDK normally executes the tools Claude calls and records each turn. To build the tool result in your own code and add an instruction after it, take over the message history. In this example with Claude Opus 5.6, `getWeatherTool` is a tool you have already defined.

1. Create the runner with request parameters, a tool list, and an iteration limit, then iterate with `await foreach`.
2. Find the tool use block. If there is none, or the stop reason isn't `tool_use`, continue with state untouched.
3. Execute the tool and push the assistant turn, the result, and the follow-up.

```csharp
var runner = client.Beta.Messages.ToolRunner(
    new MessageCreateParams
    {
        Model = Model.ClaudeOpus5_6,
        MaxTokens = 1024,
        Messages = [new BetaUserMessageParam { Content = "What's the weather in San Francisco?" }],
    },
    [getWeatherTool],
    maxIterations: 10
);

await foreach (var message in runner)
{
    var toolUseBlock = message
        .Content.Select(block => block.TryPickToolUse(out var toolUse) ? toolUse : null)
        .FirstOrDefault(toolUse => toolUse is not null);

    if (message.StopReason != "tool_use" || toolUseBlock is null)
    {
        continue;
    }

    var toolResult = new BetaToolResultBlockParam(toolUseBlock.ID)
    {
        Content = await getWeatherTool.ExecuteAsync(toolUseBlock, default),
    };

    runner.PushMessages(
        new BetaAssistantMessageParam
        {
            Content = new BetaMessageContentParam(
                JsonSerializer.SerializeToElement(
                    message.Content.Select(block => block.Json).ToArray()
                )
            ),
        },
        new BetaUserMessageParam { Content = new List<BetaContentBlockParam> { toolResult } },
        new BetaUserMessageParam { Content = "Please be concise in your response." }
    );
}
```

`PushMessages()`, like `SetParams()`, marks the state as modified. For that turn the runner neither appends messages nor executes tool calls, which is why the code supplies both the assistant message and the result.

The stop reason check matters too. After any stop reason besides `tool_use`, `pause_turn`, or `compaction`, the C# runner ends the loop regardless of your changes, so modify state only on `tool_use` turns.